**Q: Is it safe to relax a Claude Approvals rule whenever `bot:claude` wrote the commits? Those are Claude's own changes, so nobody on the team picked the code.**

That assumption doesn't hold. In a condition on `pr/authors` in `.claude/approvals.yml`, `bot:claude` can match Claude's apps. On github.com, it can also match commits that a cloud session made and signed.

Anyone with write access to the repository can have a cloud session commit code of their choice, and that commit can match `bot:claude`. Approvals can't tell whose cloud session made a commit. A match on `bot:claude` therefore doesn't show that the code came from Claude's own choices, and it doesn't identify the person who directed the session.